A base agreement and its amendments usually arrive as separate documents, so a tool that compares them has to take more than one file at a time. Multiple uploads in one invocation are accepted, and when nothing is supplied Claude is told to request the documents. Loading by document repository link or by CLM (contract lifecycle management) ID is marked "coming soon". These input rules belong to the amendment-history skill of the commercial-legal plugin, published in Anthropic's claude-for-legal GitHub repository.